In the Python Agent SDK's streaming input mode, a turn can begin with your prompt or with a notification from a background task. Hiding every notification result is a mistake, because such a result may include Claude's reply to a message you sent while the turn was running tools. To tell the two starts apart, use `ResultMessage.origin`, available in version 0.2.137 or later: `None` and `{"kind": "human"}` both point to your prompt, and a `kind` of `"task-notification"` points to a background task.

```python
def started_by(message):  # message is a ResultMessage
    if message.origin is None or message.origin["kind"] == "human":
        return "own prompt"
    if message.origin["kind"] == "task-notification":
        return "background task"
```